**Q: What is the Claude for Nonprofits plugin, and when did it come out?**

Anthropic released the Claude for Nonprofits plugin on October 26, 2026. It is a bundle of skills and connectors for Claude that Anthropic built together with about 30 nonprofits. The plugin does three jobs. It helps a team set Claude up responsibly, using the organization's own context and policies. It supports fundraising across the whole process, from research through reporting. It also takes on the operational work that stretches small teams, such as marketing and hiring tasks. Anthropic presented it as bringing new skills to every verified nonprofit organization.